**Checklist: validating Compliance API events against a newer OCSF release**

Anthropic's mapping from Compliance API Security posture activities to the Open Cybersecurity Schema Framework (OCSF), an open security event schema, targets OCSF 1.6.0. Your pipeline applies it after reading each activity and before storing it. If your validator uses a different OCSF version, compare each mapped attribute with that version's definition. Two known differences show what to look for.

**Check the event identifier.** Under 1.6.0, the activity's `id` is copied to `metadata.uid`. In OCSF 1.7.0, `metadata.uid` identifies the OCSF event itself, and the identifier from the originating system belongs in `metadata.original_event_uid`. While you are there, review the other fields that are copied unchanged: `type` in `metadata.event_code`, `organization_uuid` in `metadata.tenant_uid` and `organization_id` in `unmapped.organization_id`.

**Check the system actor's name.** When the actor is a `system_actor`, the 1.6.0 mapping writes `actor.service` to `actor.app_name`. OCSF 1.9.0 deprecates `actor.app_name` and prefers `actor.application`.

**Check the user actor's attributes.** These four apply to `user_actor` only:

| Activity field | OCSF 1.6.0 attribute |
| --- | --- |
| `actor.user_id` | `actor.user.uid` |
| `actor.email_address` | `actor.user.email_addr` |
| `actor.ip_address` | `src_endpoint.ip` |
| `actor.user_agent` | `http_request.user_agent` |

**Check the fixed values.** No activity field supplies these, so your pipeline sets them on every event: `metadata.version` is `1.6.0`, `metadata.product.vendor_name` is `Anthropic`, and `metadata.product.name` is `Compliance API`. The computed attribute `type_uid` equals `class_uid * 100 + activity_id`. For example, class `3004` with activity `4` yields `300404`.